**Required setup before a Claude in Chrome metrics pull**

Claude in Chrome has one piece of required context when it pulls metrics from analytics tools: the user must be logged into those tools in Chrome before starting. For a request that covers Amplitude and Mixpanel, that means signing into both first. The reason is that Claude navigates to dashboards and reports using the user's own sessions. All paid plan users can install the extension.